At a language school, Ingrid sent Claude a group of student essays for feedback and pasted the answers into her spreadsheet from top to bottom, first answer beside first essay. Several students then received comments about someone else's writing.

Line position is the wrong key. The Claude API's Retrieve Message Batch results endpoint (`GET /v1/messages/batches/{message_batch_id}/results`) streams one result per line of a `.jsonl` file, and those results are not guaranteed to arrive in the order of the original requests. Each line carries a `custom_id`, the ID that the developer gave the request, and that field is what ties a result to its request. In plain Python, Ingrid can index the lines by it and then look up each essay:

```python
import json

by_id = {}
with open("results.jsonl") as f:
    for line in f:
        item = json.loads(line)
        by_id[item["custom_id"]] = item["result"]
```